**Which workspace changes will Anthropic reject during an EFS rollout?**

*Writing preflight checks before we offer Enterprise Frontier Safeguards (EFS) to customers on Claude Platform. What should they catch?*

Three situations lead to a refusal:

1. **The Compliance API is off** and you turn on EFS or turn off Anthropic Human Review. Turn on the Compliance API.
2. **The target is the Default Workspace** and you make either of those changes. Use a workspace other than the Default Workspace.
3. **Human Review is still on** and you attach a bucket or key. With the Admin API, send one request that sets both storage fields, so that it attaches the bucket and turns off Human Review together.

Your preflight therefore needs the Compliance API state, the workspace's identity and the Human Review setting.